**Q: Confused about `description` versus `instructions` for Claude Managed Agents memory stores. Does the agent see both?**

Yes. For every attached memory store (a beta feature), Claude Managed Agents automatically puts a short note in the system prompt. That note lists the store's display name, its mount path, its access mode, its `description` and, when you supplied one, the `instructions` value.

The two fields have different scopes. `description` is set when you create the store and tells the agent what it contains. `instructions` is optional, goes on the store's entry in the session's `resources` array, and gives guidance for that session on how to use the store, for example "Check before starting any task." It can be at most 4,096 characters long.